**Keeping a Claude project's memory fully separate**

Normally, memory in Claude passes between a project and chats outside of projects: project chats use the user's outside memory, and outside chats can reference what the project saved when memory is on. A user who wants one project's memory kept entirely apart, such as for a fiction project with its own invented world, opens that project's page, finds Memory, and switches off "Use account memory."